**If someone without a Claude account hits their DM limit in Claude Tag halfway through a long task, does Claude just stop mid-job?**

Work that's already running can finish. Claude Tag checks the limits on organization-billed DMs when each Slack message arrives, so a running task can go past a limit. The limits for each member without a Claude account are 7 days, $50 of usage (or the **Default spend limit** when that is lower), and 50 sessions.

The cutoff shows on the next message: once a member has reached a limit, their next DM gets a prompt to connect a Claude account. After they connect, their DMs run on their own Claude account and bill to their own seat instead of your organization's usage balance.